The Claude Academy course "AI Fluency for Creative Work" is designed to help creators navigate five concerns about AI:

- Authenticity anxiety
- Dependence
- Settling for good enough
- Slop fatigue and guilt by association
- "What I do is worthless"

The video in the first lesson names these five patterns. An exercise in that lesson then asks learners which one resonates most and what specific experience or fear sits behind it.